Each vulnerability finding gets checked by agents separate from those that went looking for it: that is how Anthropic's scanning plugin for Claude Code handles verification. The search itself is carried out by agents that the plugin sends out, and the plugin also maps the repository it is scanning. Anthropic announced this beta plugin, Claude Security, in its changelog on Jul 22, 2026.